# Design note: building a skill registry from the listing

**Context.** A host application supports the MCP Skills Extension (SEP-2640, a Final-status proposal created 2026-04-23), through which Model Context Protocol servers publish Agent Skills. The host needs a registry, a table of the available skills with their names and descriptions.

**Populate it from `skills/list`.** Each entry's `frontmatter` is the YAML frontmatter of the skill's `SKILL.md`, rendered verbatim as JSON. It is not a curated subset. `name` and `description` are always there because the Agent Skills specification demands them, and `license`, `metadata` and fields from future revisions of that specification arrive unchanged. The host can fill the registry without fetching any `SKILL.md`.

```json
{
  "name": "pdf-processing",
  "description": "Extract, fill, and assemble PDF documents",
  "metadata": { "version": "2.1.0" }
}
```

**Expect unfamiliar metadata.** Keys in `metadata` that begin with `io.modelcontextprotocol/` are reserved for MCP extensions. The Skills Extension currently defines no key there, and an implementation SHOULD ignore any such key it does not recognize.

**Keep both rows on a name collision.** When one listing contains two entries with the same `name`, the host MUST disambiguate them and may not quietly discard or favor either. Showing the path segments that differ is one way to do it, such as `billing` and `support` for `acme/billing/refunds` and `acme/support/refunds`.

**Record the server in storage paths.** Content fetched later may be written to a cache directory or exposed through a virtual mount. Each such path MUST encode the server identity along with the skill's `uri`. This keeps same-URI skills from different servers apart and allows the originating server to be read back from the path.